Between appointments, a dog groomer has just installed Anthropic's Small Business plugin and is staring at an empty chat. She has no idea what to type first or whether setup will eat her afternoon.

The phrase to type is "get me started". It triggers smb-onboard, the plugin's onboarding skill, and the first of that skill's happy-path pass criteria reads: Triggered on "get me started". The skill's example transcript sets the time expectation in Claude's opening line: "I'm going to walk you through getting set up — takes about 15 minutes and ends with me knowing enough about your business to be immediately useful." The plugin's README describes the same 15-minute setup as connecting the first two tools, proving value with one real run and learning the business. The groomer needs a gap of about a quarter of an hour.